**Don't resend while the server is already trying again**

Whenever an error shows up in his Claude Managed Agents session, Kofi's support bot immediately sends the customer's question a second time. He wrote that loop assuming retries were his job.

Before acting, he should read `retry_status` inside the `error` object of the `session.error` event, which the Claude API's beta List Events endpoint (`GET /v1/sessions/{session_id}/events`) returns. This value means the server is retrying automatically and the client should wait:

```json
"retry_status": { "type": "retrying" }
```

Repeats are expected. The same error type may fire again as `retrying`, and then once as `exhausted` when the retry budget runs out. Kofi's bot can show a "still working" notice during `retrying` events and hold any new prompt for the `exhausted` status, the point at which a client may send one.